Version 2.1 of the Contributor Covenant, published at https://www.contributor-covenant.org/version/2/1/code_of_conduct.html, is the basis for the community rules in one of Anthropic's public GitHub repositories. Those rules set out a pledge of harassment-free participation, standards of behavior and enforcement steps, and they state that they are "adapted from" that covenant. The repository is anthropics/claude-code-playground, an unofficial collection from Anthropic DevRel, and the rules appear in its `CODE_OF_CONDUCT.md` file under the title "Contributor Covenant Code of Conduct".